**Q: Claude Duet says a customer owes me a certain amount. How would I check that it didn't pull the figure out of thin air?**

Look at the origin it names. Whenever Claude Duet, the research preview of Claude that works in your connected apps, hands you a number, it tells you which email, file, or spreadsheet the number came from. Summaries get the same treatment, so a recap of a long thread also points back to where the information was found. You can open that email or spreadsheet and compare. The check is worthwhile because Claude Duet can make mistakes, such as misreading a thread.